**A recommendation copied from a June slide deck**

While drafting a design for a power-grid monitoring console, Ilse finds a colleague's slides from June 2026 calling Claude Mythos 5 "the newest Mythos." She wants to know whether that still holds before naming it in her design.

Part of it does. Claude Mythos 5 was released on June 9, 2026, Anthropic describes it as the most capable model for cybersecurity and biology research, and using it requires verification through one of Anthropic's programs. It has since been succeeded, though: Claude Mythos 5.2 is the current Mythos model.

Ilse should treat Claude Mythos 5.2 as the current option. For the colleague's existing scripts that call `claude-mythos-5`, Anthropic's migration guide lays out what changes when moving from Claude Mythos 5 to Claude Mythos 5.2.